A podcast-hosting service uses Claude to write episode descriptions, and its developer wants to log how many tokens each request consumed. His current workaround estimates the number from the character count of the prompt and the reply.

No estimate is needed with the Anthropic TypeScript SDK. The response to a request has a `usage` property that reports the exact token usage for that request:

```typescript
const client = new Anthropic();

const message = await client.messages.create({
  max_tokens: 1024,
  messages: [{ role: "user", content: "Hello, Claude" }],
  model: "claude-opus-5-6"
});
console.log(message.usage);
// { input_tokens: 25, output_tokens: 13 }
```

In this sample output, `input_tokens` is 25 and `output_tokens` is 13. He can drop the character-based guess and record the two values from `message.usage` next to each episode description that the service generates.